A user can end up on an unapproved host even after an admin restricts Claude Desktop's SSH sessions. One route is the user's SSH config, where the `Host` entry for an allowed name may carry a `ProxyCommand` setting, and whatever it connects to is allowed too. Another is asking Claude to run `ssh` through the Bash tool inside a session. A third is switching to the Claude Code CLI or an IDE extension, neither of which reads the restriction. All three examples fall outside what the `sshHostAllowlist` managed settings key covers.